An Owner, meaning an Owner or Primary Owner, takes part at four points when a Claude Enterprise MCP tunnel switches to a certificate authority (CA) that setup added. Working on the tunnel's page, opened from **Organization settings > Tunnels** in claude.ai, the Owner finds the added CA under **Certificates**, compares it with the CA fingerprint printed from the install, revokes the old CA after the tool call test passes, and revokes the install's setup tokens under **Setup tokens**.